**Copy, don't move: renewed certificates on Docker Compose**

How you replace the files decides whether the proxy notices them. On a Claude Enterprise MCP tunnel running under Docker Compose, the proxy misses any file that `mv` or `install` put in place. To deliver a renewed key and certificate, go to the install's deployment directory and copy over the old ones, pointing `/path/to` at the folder with the new pair. The command to use is `cp`:

```bash
sudo cp /path/to/tls.key data/tls.key && sudo cp /path/to/tls.crt data/tls.crt
```